**How to write, test and save an eval for a Claude skill**

This procedure comes from the Claude Academy course AI Fluency for Scientists (beta), where a skill is something you build to do part of your work the way you would. An eval is a reusable way to tell whether that skill did a good job. It names the attributes of a good output and states what passing looks like for each.

1. **Draft it yourself.** You know what good looks like in your work. List three attributes of a good output and put a line after each that describes a pass.
2. **Ask Claude for critique.** Paste the draft into a chat and ask which lines two people could grade differently and what important points are missing. Request suggested changes, not a rewrite.
3. **Choose what to accept.** Claude's suggestions are advice, and you decide what counts as good.
4. **Run the skill in a new chat.** If memory is on, turn it off for that chat only, before the first message, so that Claude has only the skill to go on. Then send:

```
Make up a realistic input for my [name of your skill] skill and show it to me. Then use the skill on it.
```

5. **Grade twice.** Score the result yourself first, then ask Claude in the same chat for pass or fail on each line, with the evidence. Rewrite any line on which you disagree, because it is too vague.
6. **Store the eval in the skill.**

```
Add the final eval to the end of my [name of your skill] skill, under the heading “How to check the result.” Then show me the instructions.
```